Some plans don't include Code Review, the managed service in which Claude posts findings on GitHub pull requests. A developer on such a plan can still get Claude's review of their work by doing it locally: open a Claude Code session and ask for a review of the branch there. The command for this local review is `/code-review`.